`owner/repo#123` became the required form for clickable issue and pull request (PR) references in Claude Code 2.1.84, released on March 26, 2026. A reference written with the owner and repository before the number turned into a link. A bare `#123`, with no owner or repository, was no longer auto-linked after that change.